# Design note: archive, cancel and delete across beta resources in the Anthropic TypeScript SDK

A cleanup helper that covers dreams, tunnels, tunnel certificates and organization external keys can't use one method name for all four. Each of these beta resources in the Anthropic TypeScript SDK has its own verbs, arguments and return types.

**Dreams** offer two POST operations under `client.beta.dreams`. `archive(dreamID, { ...params })` goes to /v1/dreams/{dream_id}/archive and `cancel(dreamID, { ...params })` goes to /v1/dreams/{dream_id}/cancel. A `BetaDream` comes back either way, so the helper should have its caller state which one is wanted.

**Tunnels** are archived. `client.beta.tunnels.archive(tunnelID, { ...params })` posts to /v1/tunnels/{tunnel_id}/archive and returns a `BetaTunnel`. That is the same type returned by `create({ ...params })` (POST /v1/tunnels) and `retrieve(tunnelID, { ...params })` (GET /v1/tunnels/{tunnel_id}). Candidates can be found with `list({ ...params })`, a GET /v1/tunnels call that returns a `BetaTunnelsPageCursor`.

**Tunnel certificates** are archived too, with a catch in the signature. The path /v1/tunnels/{tunnel_id}/certificates/{certificate_id}/archive names the tunnel first, yet `client.beta.tunnels.certificates.archive(certificateID, { ...params })` expects the certificate ID as its first argument. `certificates.retrieve(certificateID, { ...params })`, a GET on that path without `/archive`, follows the same rule. Both return a `BetaTunnelCertificate`.

**External keys** are deleted. `client.beta.organization.externalKeys.delete(externalKeyID)` is the only call in this helper that uses the DELETE verb, on /v1/organizations/external_keys/{external_key_id}, and it returns an `ExternalKeyDeleteResponse`. It takes the ID alone, as does its sibling `validate(externalKeyID)`, which posts to that path plus `/validate` and returns an `ExternalKeyValidateResponse`.